**Q: Our backend discards everything in a Claude Messages API response except the text. Will that hurt us when Access Transparency reports a view?**

Yes. Access Transparency records human views of your covered content by Anthropic personnel as `anthropic_access` events on the Compliance API Activity Feed, and each event identifies the viewed request by message ID:

```json
"resource_details": { "type": "message", "id": "msg_0ExampleExampleExample" }
```

That `msg_...` value is the same one the Messages API returns in the `id` field of every response body. If you never stored it, you have nothing to match the event against. Start logging `id` now, next to metadata such as the application, end user, or conversation, then join `resource_details.id` against those logs when an event arrives.